Alongside its guest, bulk and cloning tools, the RSVPify connector for Claude lists further tools on its Claude marketplace page:

```
build_agent
complete_import
counts_by
create_agenda_item
create_block
create_campaign
create_contact
```

Four of these seven share the `create_` prefix and are named for agenda items, blocks, campaigns and contacts. The remaining three are `build_agent`, `complete_import` and `counts_by`.